Two hundred vending machines each report stock through one lookup tool, and the operator's Java service wants Claude to write code that loops over them and calls that tool from the code.

Programmatic tool calling on the Claude API is made for tools invoked from code execution. It is non-beta, and the Anthropic Java SDK types involved are `CodeExecutionTool20260120`, `Tool` and `ContentBlockParam`. Setup has two steps in two places. The tool definition lists code execution as an allowed caller, and the next request carries the id of the container from the earlier response:

```java
// on the Tool definition
.addAllowedCaller(Tool.AllowedCaller.CODE_EXECUTION_20260120)

// on the next request
.container(response.container().get().id())
```

The date in the constant, 20260120, is the same as in `CodeExecutionTool20260120`. Both requests are sent with `client.messages()`.